**So in the Deal Desk sample, the Brightline Motion deal got past the LOI and only fell apart later, over systems integration. Is that correct?**

Yes. Brightline Motion is a fictitious 2025 deal recorded as a seed memory in Deal Desk, the Claude Managed Agents workshop sample in Anthropic's anthropics/cwc-workshops repository. The letter of intent (LOI) was signed at 10.1x, and the acquirer walked away afterward, at the confirmatory stage. Integration of the ERP and MES systems had been scoped at 6 months, but vendor quotes came back at 14 to 18 months. With integration running far longer than planned, the synergy case for the acquisition evaporated, and the abandoned transaction left a $1.8M dead-deal cost.